**We want skills, vaults and memory stores on Claude Platform to sit in our repo as files, next to the app code. Is there an endorsed approach?**

Use `ant apply`, a command of the Anthropic CLI (`ant`). It is the recommended way to keep Claude Platform resources as version-controlled files, and it covers all three kinds you named. The full list is agents, environments, skills, memory stores, vaults and deployments, so your agent and environment definitions can live in the same repository.

Each resource kind has its own file layout under `ant apply`, files can reference one another by path, and the command has a CI setup.